RS256 is the algorithm that a Sign in with Claude app gets only by request: someone has to switch the app to it in the Claude Console. Without that switch, Anthropic signs the app's ID tokens with ES256. No third option exists, since these two are the only algorithms Anthropic uses for the signature. Signing in with Claude is a Beta Service, and this behavior can change during the beta.